Two failures need avoiding when self-hosted Claude Managed Agents moves to 0.20.0 behind a PgBouncer pooler running in transaction mode. With a PgBouncer older than 1.26, the new release's agent sessions can end for good. With 1.26 or newer, the release you are leaving can stall. The way through is to switch out of transaction mode ahead of the upgrade, which also holds for Azure's built-in PgBouncer. Once 0.20.0 is certain to stay, transaction mode is an option again, provided PgBouncer is 1.26 or later.